Fatima, a platform engineer, forgot to copy a permissions file into her repository before starting a large port. She would like to know whether Claude is supposed to add it for her.

It is not. The Claude Code Migration Kit's translation kickoff prompt, `prompts/04-translation-kickoff.md`, tells Claude to verify `.claude/settings.json` before any fan-out to multiple agents, and never to install or overwrite it. That file holds the deny rules for the migration's expensive commands. The prompt, written in the human's voice, explains: "installation is my act, because that's the moment I decide the referee price".

When the file is missing, Claude's instruction is to stop and wait. It either tells Fatima to install `templates/settings.json` or records her explicit waiver in the deviation log. Fatima then chooses between copying the template herself and stating that she waives it.